**What states can a geometry estimate's approval be in, in Anthropic's claude-for-manufacturing plugin?**

There are three. The geometry estimate contract in the claude-for-manufacturing plugin (GitHub repository anthropics/claude-plugins-official) defines `approval.status` as a required enum whose values are `draft`, `confirmed` and `declined`. A geometry estimate describes a part as the plant would make it, read from the customer's drawing, and the `quote-build` skill derives hours from it. Because the field is required, every estimate carries one of the three values. A freshly generated estimate looks like this:

```yaml
approval:
  status: draft
  by: null
  at: null
  note: null
```

The values `confirmed` and `declined` record the estimator's ruling at Gate 3, the review point where the proposed way of making the part is checked.